After switching CI vendors, a ticketing company for live music still has its former identity provider registered with its Claude organization. A developer wants to find that entry's ID and retire it from a script.

Such registrations are federation issuers in Claude Platform's Workload Identity Federation (WIF). Each issuer represents an OIDC identity provider and has an ID beginning with `fdis_`. With an `org:admin` OAuth token, the Python SDK lists and archives them through the Admin API:

```python
client = anthropic.Anthropic()

for issuer in client.organization.federation.issuers.list(limit=20):
    print(f"{issuer.id}: {issuer.name}")

archived = client.organization.federation.issuers.archive(
    "fdis_01ABCDEFabcdef0123456789XY"
)
print(f"archived_at: {archived.archived_at}")
```

She picks the old provider's ID from the printed list and passes it to `archive`, which returns the issuer with its `archived_at` field.